plugin-dev's mcp-integration skill advises testing a Model Context Protocol (MCP) integration before publishing a Claude Code plugin. It also says to handle connection errors and tool errors gracefully, and it lists skipping error handling among the things not to do. For testing it names two tools. One is the `/mcp` command, which shows all servers including those provided by plugins. The other is debug logging:

```bash
claude --debug
```